An IT administrator at a university press had set up automatic notifications that covered the whole organization's code scanning, not just a single project. After the scanning tool was upgraded, she looks for that setup and can't find it.

Those notifications were organization-wide webhooks in the earlier version of Claude Security, which Anthropic retired. According to the Claude changelog entry dated November 23, 2026, organization-wide webhooks aren't copied to the latest version. Waiting won't bring them over; they have to be created again. An organization owner does this on the Webhooks page in Claude Security. If the administrator is an organization owner, she can recreate them there herself. If she isn't, she needs to ask someone who holds that role.